Google Ads Optimizer - Automations.app is a plugin in the Claude marketplace, made by Automations.app. It does three jobs for Google Ads accounts: it audits campaigns, validates conversion tracking and prioritizes profitable improvements. The plugin works from one of two kinds of input, either exports or read-only reports that have been authorized. Its marketplace listing offers an "Add to Claude" option.